**How to decline a tool call and still answer it (Claude API, Python SDK)**

When a Claude turn ends with `stop_reason == "tool_use"`, each `tool_use` block needs a matching `tool_result`, including the calls your code refuses to execute. A refused call gets a result marked `"is_error": True`. The steps below apply to a manual streaming loop with a `write_file` tool that takes `path` and `contents` and uses eager input streaming, under which the server does not validate the input.

1. Check types. An unescaped quote inside a JSON string can lead the SDK's tolerant parser to hand back a silently shortened or mistyped input. Skip the tool and report `INVALID_JSON`.
2. Check the location. A correctly typed `path` is still untrusted model output. `..` segments, absolute paths and symlinks can each lead outside the project root, and schema validation catches none of them.
3. Run what passes, using the resolved path.
4. Append the assistant turn, then one user message holding every result.

```python
ROOT = Path.cwd().resolve()
tool_results = []
for block in [b for b in response.content if b.type == "tool_use"]:
    args = block.input
    result = {"type": "tool_result", "tool_use_id": block.id}
    if not (isinstance(args, dict) and isinstance(args.get("path"), str)
            and isinstance(args.get("contents"), str)):
        tool_results.append({**result, "is_error": True,
            "content": json.dumps({"INVALID_JSON": json.dumps(args)})})
        continue
    target = (ROOT / args["path"]).resolve()
    if not target.is_relative_to(ROOT):
        tool_results.append({**result, "is_error": True,
            "content": "path escapes the project root"})
        continue
    tool_results.append({**result,
        "content": run_tool(block.name, {**args, "path": str(target)})})
messages.append({"role": "assistant", "content": response.content})
messages.append({"role": "user", "content": tool_results})
```

Here `response` is the message from `stream.get_final_message()`, `run_tool` is your own dispatcher, and `json` and `Path` come from the standard library. Both rejections happen before anything is written to disk.